Priya manages IT for a logistics firm whose staff work in Word, Excel and Outlook all day. Her company already reaches AI models through a cloud platform, and she wants the Claude add-in for Office to connect through that same route. She asks whether anything helps set this up.

Claude for Microsoft 365 Install, a plugin listed in the Claude marketplace on claude.com, is built for this job. It provisions direct cloud access for the Claude Office add-in, and it names four routes: Vertex AI, Bedrock, Azure AI Foundry, or an LLM gateway. Priya checks which of the four her company uses. If it is one of them, she can add the plugin from its marketplace listing with the "Add to Claude" button and use it to provision the add-in's access through that route.